Claude Managed Agents (beta), Anthropic's managed agent harness, asks for credentials and a beta header before you can start. The credentials are either for the Claude API or for a cloud platform that offers Managed Agents. The beta header goes on each request to a Managed Agents endpoint, and in raw HTTP it looks like this:

```
anthropic-beta: managed-agents-2026-04-01
```

For cloud or self-hosted sandboxes, the organization must also not have HIPAA readiness enabled.